**`joinMeeting` and `startMeeting` on iOS (Zoom Meeting SDK React Native wrapper)**

`joinMeeting` and `startMeeting`, as implemented in the iOS bridge of the Zoom Meeting SDK React Native wrapper, call native meeting service methods. The iOS bridge is the wrapper's native side for iOS, and each of the two calls resolves or rejects a promise. The Zoom plugin, a partner-built Claude plugin in the anthropics/knowledge-work-plugins GitHub repository, gives this account in the native bridge notes of its Meeting SDK React Native reference.